An instant meeting, in the Zoom plugin's meeting lifecycle example, is a Zoom meeting with no fixed time, created by setting `"type": 1`. The request body omits both `start_time` and `duration`. Besides the type it holds just a `topic` and a `settings` object, posted to `https://api.zoom.us/v2/users/me/meetings`:

```json
{
  "topic": "Quick Team Sync",
  "type": 1,
  "settings": {
    "join_before_host": false,
    "waiting_room": true,
    "approval_type": 2
  }
}
```